**Listing all seventeen actions to change two**

For a greenhouse operator's irrigation scheduler, a developer wrote out a setting for every mouse and keyboard action, although he only wanted to withhold the middle click and defer loading of the held key.

Claude's computer use toolset, `computer_toolset_20260801` on the Claude API, takes per-member settings in `configs`, keyed by member name. A member is one of the toolset's 17 actions. Each accepts `enabled`, which defaults to `true` for all 17, and `defer_loading`, which serves tool search and defaults to `false`. Members left out of `configs` keep those defaults, so two keys are enough:

```json
{
  "type": "computer_toolset_20260801",
  "configs": {
    "middle_click": { "enabled": false },
    "hold_key": { "defer_loading": true }
  }
}
```

Should Claude call the withheld `middle_click` anyway, the application returns a `tool_result` with `is_error: true` for that block.